A developer at a hotel chain wrote a cleanup worker that resends every failed request once per second, whatever came back. It removes seasonal claude.ai projects through Delete project in the Compliance API, which is available to Claude Enterprise organizations.

For projects in the new projects experience, a call that doesn't return 200 is handled by three ordered rules, and the first match wins:

1. If the response has the header `x-should-retry: false`, don't repeat the call.
2. After a timeout or a 5xx response, repeat the call with backoff, meaning growing pauses between attempts.
3. After a 429, wait at least `retry-after` seconds, then repeat the call, and back off if the 429 repeats.

The worker's single fixed loop should become three branches tested in that order. The header check comes before any look at the status code.